`write-agent-instructions` is a skill that comes with AI Agents for GoHighLevel, a MakeBox plugin listed in the Claude plugin marketplace. It writes, improves or changes the instructions, also called the prompt, of an AI chat bot, SMS bot, phone agent or AI receptionist for a business. One case for using it is when someone asks to write a prompt or instructions for a bot.